`workflow_run.created` is the Claude Managed Agents (beta) event that describes a dynamic workflow run, meaning a run of a multi-phase workflow written by the agent. It holds the run's name and description along with the name and description of each phase. Names in this event are cut to 64 characters, so a longer phase name appears only in part.